Questions about disposals in TRES Finance map to particular fields: their total proceeds are in `proceeds`, their cost of goods sold is in `cogs`, and net realized gains or losses are in `totalRealizedGains`. The holding-period split of those gains appears as `totalShortTermRealizedGains` and `totalLongTermRealizedGains`. For current inventory, the total cost is `costBasis` / `totalCost` and the quantity is `totalRunningInventoryQuantity`, while `runningBalance` tracks the running token balance. The tres-cost-basis skill reads all of these from the `costBasis` object nested in each `assetBalance` result.

```graphql
results {
  costBasis { proceeds cogs totalRealizedGains totalCost runningBalance }
}
```